**We have a mix of groups: some an admin made by hand and some that came in from our identity provider. I believe Terraform's Anthropic provider can tell me which is which. True?**

True. The `anthropic_beta_rbac_group` resource in the Anthropic Terraform provider exposes a read-only String attribute, `source_type`, that tells how the RBAC Group was created. It has exactly two available values.

A value of `"direct"` marks a group that was created directly, for example in the organization's admin settings. A value of `"scim"` marks a group that was provisioned by the identity provider. Since the attribute is read-only, you can inspect it, but you cannot set it in your configuration.